# Code review: a theme mod for the Claude Desktop app's Code tab

The JavaScript below comes from a Claude Code mod (a plugin with code) that should apply both colors and a message style. `theme` holds colors built by `makeColors`. The submitted version has four faults.

```javascript
// Submitted version: contains errors
const style = {
  Text: { fontFamily: ['Georgia'] },
  Heading: { backgroundColor: '#e9e9ec' },
  UserMessage: { rotate: 5 },
}
await $.theme.set({ colors: theme })
await $.theme.set({ style })
```

**Font.** `fontFamily` takes a one-item list, and the item must be `sans`, `serif`, `mono`, `cursive`, or `code`, the app's code font. `$.theme.set` rejects anything else, including `Georgia`.

**Heading.** `Text` and `Heading` take text properties only: `color`, `fontFamily`, `fontSize`, `fontWeight`, `italic`, `letterSpacing`, and `lineHeight`. Box properties such as `backgroundColor` belong on `UserMessage`, `AssistantMessage`, or `ToolUse`. The two message keys also take all text properties and `rotate`, while `ToolUse` adds only `color` and `fontFamily`.

**Tilt.** `rotate` is in degrees and runs from `-3` to `3`.

**Two calls.** Every `$.theme.set` call replaces the entire theme, so the second call drops the colors. A `$.theme.set` or `$.theme.clear()` call from any other mod in the session likewise removes earlier colors, backdrop, message style, and sound. Send everything in one call, and run a single theme-setting mod at a time.

The corrected version also handles Claude Code versions before v2.1.329, which reject calls containing `style` or `sound`. It logs the error and retries without the style, which preserves the colors.

```javascript
const style = {
  Text: { fontFamily: ['serif'] },
  Heading: { color: '#1c1c1f' },
  UserMessage: { rotate: 3 },
}

export function register(on) {
  on('session.start', async ($, e, next) => {
    try {
      await $.theme.set({ colors: theme, style })
    } catch (error) {
      $.ui.log(error.message)
      await $.theme.set({ colors: theme })
    }
    return next(e)
  })
}
```